The Superhuman Docs plugin for Claude provides ten table tools, the largest group among its 24. Two act on whole tables: `table_create` and `table_delete`. Three concern columns: `table_columns_read`, `table_columns_manage` and `table_columns_delete`. Three concern rows: `table_rows_read`, `table_rows_manage` and `table_rows_delete`. The last two, `table_view_manage` and `table_view_delete`, concern table views.